**Where do permission prompts from background subagents show up?**

*If a Claude Code subagent is working in the background and needs approval, will I see it? I'm also afraid that hitting Esc kills the whole subagent.*

You'll see it, and Esc is narrower than that. Claude Code runs subagents in the background by default, apart from certain cases that run in the foreground. A background subagent surfaces its permission prompt in your main session, and the prompt names which subagent is asking. Pressing Esc denies that single tool call, and the subagent keeps running.

Foreground subagents show the same permission prompts you would get in the main conversation, at the moment each tool call happens.